Chen, a school district's systems administrator, is moving from a shared secret to personal work-account logins. After changing one setting in the setup form, he notices that the box for the key has vanished and new boxes have appeared.

The **Foundry credentials** card in Claude Desktop on 3P with Microsoft Foundry shows the fields for the chosen **Credential kind**. With **Static API key**, it takes the **Azure AI Foundry resource name** and **Azure AI Foundry API key**, and the Entra ID fields are hidden.

With **Interactive sign-in**, the API key field is hidden. Chen enters the resource name, **Entra ID tenant ID** and **Entra ID client ID**. He sets **Entra ID sign-in flow** to `browser` or `broker`, or leaves it empty for the default device-code flow.

**Azure AI Foundry base URL** is optional under both approaches and serves to route requests through a gateway.